**Resuming a session from a different folder**

If a Claude Agent SDK session started in one directory and `resume` is called from another, the outcome depends on the bundled CLI. An SDK version that ships a CLI older than Claude Code v2.1.223 checks only the current project directory and its git worktrees. From v2.1.223 on, Claude Code looks further afield for the ID, so the working directory no longer matters, provided the session file is present on the current machine. This wider search is the cross-directory lookup.